**We run a coordinator that delegates to its own copies and to a separate reviewer agent. Who receives the extra tool I grant at session creation?**

The coordinator and its copies receive it, and the reviewer does not. In a multiagent Claude Managed Agents session, overrides passed with `agent_with_overrides` (the create-time form that replaces parts of an agent's configuration for one session) apply to the coordinator and to its `{type: "self"}` copies.

Your reviewer is a roster agent referenced by ID. Roster agents referenced that way always use their own as-created configuration, whatever the session overrides. The same split holds for any overridable field, so an overridden `model` or `system` also reaches only the coordinator and its `self` copies.